**Q: What makes an adverse event "serious" in the clinical-trial-protocol skill?**

Anthropic's clinical-trial-protocol skill uses the regulatory definition of a serious adverse event (SAE) per 21 CFR 312.32 for drugs or 21 CFR 812.3(s) for devices. Any one of six criteria is enough:

1. Death
2. Life-threatening
3. Hospitalization (new or prolonged)
4. Persistent/significant disability
5. Congenital anomaly/birth defect
6. Important medical event requiring intervention

Planned protocol hospitalizations, elective procedures and social admissions are excluded. The definition goes in protocol Section 8.3.2, where Claude also lists 5-10 potential SAEs for the intervention under study.